When findings from sales, costs, budgets, KPIs or similar business data need presenting in Claude, the Zebra BI plugin has a skill intended for that moment. It uses a tool named `render_visual` to display the figures as an interactive IBCS-style Zebra BI chart or table, IBCS being the notation these visuals follow. The skill is called chart-from-data.